**Looking up one memory store on Amazon Bedrock**

A developer who runs Managed Agents on Amazon Bedrock and wants the record of a single memory store (a named container holding agent memories) sends an HTTP GET request with that store's ID in the URL. The route begins with `/anthropic/v1/`, continues with `memory_stores/` and finishes with the ID. This operation belongs to the beta API, and its full form is shown here:

```
GET /anthropic/v1/memory_stores/{memory_store_id}
```